**Comparison: Client Signals and Conversation Intelligence in Zocks**

Zocks, which calls itself the AI assistant for financial advisors and reports being trusted by 5,000+ firms, is listed on the Claude Marketplace as an "AI Platform for Financial Services" powered by Claude. Two of the capabilities it describes draw on client conversations but serve different purposes.

| | Client Signals | Conversation intelligence |
|---|---|---|
| What it surfaces | Life events: inheritances, job changes, and retirements | Which topics come up, how clients feel, and where service is thin |
| Coverage | Every conversation | Every office and advisor |
| What follows | The event is flagged for outreach | The firm has evidence for coaching |
| Stated aim | Catching life events before clients leave | Seeing how clients are being served |

Client Signals is concerned with changes in a client's life. When a conversation reveals an inheritance, a new job, or a retirement, the feature detects it and raises a flag, with the purpose, in Zocks's words, that "no household goes quiet unnoticed."

Conversation intelligence looks at the service the firm delivers. It shows subjects, client sentiment, and thin service across offices and advisors. Zocks says this evidence lets a firm coach the rest of its team up to the standard that its top advisors set.